**Organizing a desktop with Claude Desktop**

Claude Desktop is the app through which Claude reaches files on a computer. Once a user grants it access to the desktop, Claude can organize the scattered files there according to what they contain. It reads through loose screenshots, project folders with cryptic names and downloads that were never moved, then sorts them into a clean folder structure. When the work is done, Claude gives a summary of what went where. The desktop app has to stay open while Claude works on the files.